`was opened without the sites its resource declares` is wording that can appear in the `[mcp-ext-apps-host]` console line that names `frameDomains`, the line where Claude reports on an MCP App's declared origins. For a custom connector, which is one that a user adds to Claude by URL, the wording means that embedded sites are available for the connector in that conversation. The site is missing for one of two other reasons: the origins weren't allowed, or they didn't pass Claude's own check.